Container-hour billing, the model used for code execution, is replaced by session runtime when you use Claude Managed Agents. Session runtime costs $0.08 USD per session-hour and accrues while the session's status is `running`. No container hours are charged in addition to it, so a cost estimate for a session needs no separate container line. That rate is Anthropic's and doesn't apply on Amazon Bedrock, where AWS bills the usage.